Griffin31 is a plugin listed in the Claude marketplace for working a Griffin31 account. Its listing names four parts of the job: pick where to start, plan what to fix, remediate it in the Microsoft portals, and track the work in Griffin31 cases. The fixes are made on the Microsoft side, while the tracking is kept in Griffin31 cases.